# Speaker notes: a five-slide leadership briefing on EFS

**Slide 1: The offering.** Enterprise Frontier Safeguards, or EFS, gives eligible organizations Zero Data Retention while they use Claude's most capable models. Anthropic doesn't retain our prompts and responses, and Sealed Safety Data is written to storage we own. Say clearly that it is in beta.

**Slide 2: What we take on.** EFS includes customer-owned storage and also review of Safety Cases by people at our organization. We need reviewers as well as a bucket.

**Slide 3: Contract.** The beta is available under our agreement with Anthropic, such as the Commercial Terms of Service, the Service Specific Terms and the Internal use only terms. If someone asks about training: Anthropic needs explicit permission before training Claude models on enterprise data.

**Slide 4: Getting in.** Start at the Programs page in the Claude Console. If **Enterprise Frontier Safeguards** isn't shown there, we submit an application. Once Anthropic confirms we are eligible, one of our Organization Admins accepts the terms from that page. Two platforms differ. Amazon Bedrock access comes through AWS, and Claude Models on Google Cloud (Google managed) access comes through our Anthropic account team.

**Slide 5: Size of the change.** On Claude Platform we turn EFS on workspace by workspace, so there is no organization-wide cutover. We can begin with one team's workspace. The others don't change, including any that are on Legacy ZDR.